Cyera ran data-mapping exercises before it rolled out Claude Cowork to its employees. The exercises covered three questions: which systems Claude would connect to, which of them contained production data, and how the cybersecurity company would maintain observability. Joe Tustin, Principal Technologist, Applied AI, said the team also had to do a lot of work with the system and business owners of each connected system, to learn what people wanted to use it for, what data they needed and how Claude could access it. He called that "a huge unlock."